Idle cleanup switching back on and the server using your terminal's values for model calls are two problems that environment variables can cause in a Docker Compose restore of self-hosted Claude Managed Agents. Prevent both by picking one terminal for all `docker compose` commands and clearing four variables in it. Compose would hand the three `ANTHROPIC_` values to the server, and `CMA_SANDBOX_WORKSPACE_KEEP` is the one that can re-enable cleanup:

```bash
unset ANTHROPIC_BASE_URL ANTHROPIC_API_KEY ANTHROPIC_AUTH_TOKEN
unset CMA_SANDBOX_WORKSPACE_KEEP
```